**Q: A teammate insists tool use in the Anthropic TypeScript SDK is still a beta and isn't supported on Bedrock or Vertex. Is he right?**

His information is out of date. Tool use did start as a beta, in version 0.20.0 of the Anthropic TypeScript SDK (`anthropic-sdk-typescript`) on 2024-04-04. Version 0.22.0, released on 2024-05-30, made tool use generally available and also available on third-party platforms. That release added tools support for Bedrock, for Vertex and for streaming.

Version 0.22.0 brought one typing change too: it added stream event type aliases with a `Raw` prefix. So the beta label applied to the period from 0.20.0 until 0.22.0, roughly April to the end of May 2024.